The recommended rollout for Claude Tag, Claude working in Slack channels, proceeds in rings. The organization's spend ceiling is set once, and everything after that expands a channel at a time. Ring one is a single pilot channel that the admin team lives in. Ring two is one team with real work in its channel and its own instructions. Ring three is everyone who asks. Admins move to ring two only after the first week's checks turn uneventful: spend by channel on the Usage page, scheduled work on the Activity page, or asking Claude Tag what it has been working on.